Under 30 minutes from signup to a working voice agent, for a non-technical user and through natural language alone, was the target that preceded Composer, the Claude-powered AI agent built by the voice agent platform Vapi. The target answered a gap between strong signups and soft activation. Getting new customers started had relied on docs, example code and field engineers. According to CEO and co-founder Jordan Dearsley, people technical enough to read the API reference and wire up a call got to a prototype in a day or two, while others landed in a support channel or a sales conversation, or logged out.